A person on a Claude Pro, Max, Team, or Enterprise plan who wants Claude's help while working in Microsoft Word can get it through an add-in. For all four plans, that add-in has reached general availability. It places Claude in the Word document workflow, covering jobs such as questioning a document, editing a passage, or filling a template. Its name is Claude for Word.